**What does a minimal computer use loop look like in Python?**

*Simplest version, please.*

This simplified Python loop assumes `client = anthropic.Anthropic()`, a `TOOLS` list holding only `{"type": "computer_toolset_20260801"}`, and a `process_tool_calls` helper in your application that runs the requested desktop actions in order and collects their results:

```python
def sampling_loop(model, messages, max_iterations=10):
    for _ in range(max_iterations):
        response = client.messages.create(
            model=model,
            max_tokens=4096,
            messages=messages,
            tools=TOOLS,
        )
        messages.append({"role": "assistant", "content": response.content})

        tool_results = process_tool_calls(response)
        if not tool_results:
            return messages

        messages.append({"role": "user", "content": tool_results})

    return messages
```

Each pass stores Claude's reply in the history before running anything. An empty result list marks the task as complete, and the function returns `messages`. Otherwise all the results travel back together in one user message.